To distribute a TypeScript customization for Claude Code, a developer packages it in a plugin and submits the plugin to the Claude directory. Other people then get it from that directory, or by running `/plugin` in the CLI. This is the route Anthropic set for mods, the functions that change Claude Code's behavior and interface. Because plugins are their container, installing and sharing them follows the usual plugin process. The CLI and the desktop app both support mods.